**Flagged conversations after a training opt-out**

Detecting harmful content, enforcing policies, advancing safety research and improving internal trust and safety models are uses that Anthropic may make of a conversation its safety classifiers have flagged. On consumer products such as Claude Free, Claude Pro and Claude Max, these uses can continue for a user who has opted out of model training. Flagged conversations are therefore an exception to the off position of the privacy setting named "Help Improve Claude".